HIPAA eligibility is a property of a Claude API feature, not of the outcome of a request. When a HIPAA-enabled organization uses a feature that is not eligible, the feature stays outside HIPAA readiness whether the call succeeds or returns a `400` error. The browser use tool shows this: it is not covered under HIPAA readiness, yet requests that include it are not blocked. Protected health information (PHI) must not be sent through any non-eligible feature.